`reportDaily`, `reportCloudRecording`, `reportTelephone`, `getBillingReport` and `getBillingInvoicesReports` are usage and billing operations in the Reports tag of the Zoom Meetings API. They get, in that order, the daily usage report, the cloud recording usage report, telephone reports, billing reports and billing invoice reports. All five are GET requests relative to `https://api.zoom.us/v2`, as listed in the Zoom plugin's Meetings reference in anthropics/knowledge-work-plugins.

```text
GET /report/daily             reportDaily
GET /report/cloud_recording   reportCloudRecording
GET /report/telephone         reportTelephone
GET /report/billing           getBillingReport
GET /report/billing/invoices  getBillingInvoicesReports
```